The skill cap in the Claude Managed Agents repository skill scanner is 64. When a session mounts a GitHub repository (beta, `anthropic_cloud` environments only), the first 64 skill directories under the root `.claude/skills/` are announced to the agent. Directories past that number are dropped, and no error is raised. A repository with a large skill library should keep the skills that sessions rely on early and few.